**Counting down from 18: cloud effort lists ordered by size**

Effort controls how many tokens Claude spends on a response, and each cloud platform supports it on its own set of models. The sets are easier to remember when ranked by length.

**18 models.** The longest cloud list belongs to the Messages API on Microsoft Foundry (hosted on Anthropic) and on both Claude Models on Google Cloud offerings, Anthropic managed and Google managed. It holds Claude Opus 5.6, 5.5, 5, 4.8, 4.7, 4.6 and 4.5; Claude Sonnet 5.6, 5.5, 5 and 4.6; Claude Haiku 5.5; Claude Fable 5.2, 5.1 and 5; and Claude Mythos 5.2, 5.1 and 5.

**17 models.** Removing Claude Mythos 5 from those 18 gives the list that the Messages API on Amazon Bedrock (bedrock-runtime) shares with Managed Agents on Amazon Bedrock.

**15 models.** Removing all three Claude Mythos models from the 18 gives Claude Platform on AWS, where the Messages API and Managed Agents have identical lists.

**11 models.** The Messages API on Amazon Bedrock covers less than Managed Agents on the same platform: Claude Fable 5.1 and 5, Claude Mythos 5.1 and 5, Claude Opus 5.5, 5, 4.8 and 4.7, Claude Sonnet 5.5 and 5, and Claude Haiku 5.5.

**7 models.** Microsoft Foundry (hosted on Azure) is the smallest, and it lists the Messages API only: Claude Opus 5.5, 5 and 4.8, Claude Sonnet 5.6, 5.5 and 5, and Claude Haiku 5.5. The Claude Fable and Claude Mythos families are absent, as are Claude Opus 5.6, 4.7, 4.6 and 4.5 and Claude Sonnet 4.6.

The smaller sets do not always nest. Claude Sonnet 5.6 is among the seven on Azure hosting but not among the 11 on the Amazon Bedrock Messages API. Claude Opus 4.5, present in the three longest lists, is deprecated on Anthropic-operated platforms.